**Do I add `read:org_audit` on top of the two compliance scopes, or is it an alternative?**

*My job will compare attestation activities stored from the Compliance API's Activity Feed with current Security posture results, and I was about to request all three scopes.*

It is an alternative. The comparison reads from two places, and a Compliance Access Key can be authorized for them in either of two ways. One option is `read:org_audit` by itself, which covers both reads. The other is a pair: `read:compliance_org_data` for the Security posture endpoint plus `read:compliance_activities` for the Activity Feed. With the pair you need both scopes, because each one covers only its own read. Whichever option you choose, the key must cover the organization you are checking.